Where do the team rules go? A developer building a city-budget explorer for journalists looks for a routing table, because the lead agent farms out one-line lookups yet parses every large spreadsheet alone. In Claude Managed Agents multiagent sessions (beta), the coordinator gets delegation tools automatically and decides when to use them, so the rules belong in its `system` prompt. That prompt should say what goes to whom, how many subagents run at once, what the coordinator keeps, what is too small to delegate, and which tasks start a dynamic workflow run, the mode for work with many pieces. As a Python string for the `system` argument of `client.beta.agents.create()`:

```python
system = (
    "Send spreadsheet parsing to Table extractor, up to four at once. "
    "Keep the analysis and final story notes for yourself. "
    "Do single-figure lookups yourself. "
    "For more than 50 files, start a workflow run."
)
```

Each handed-off task still needs its paths, constraints and report format.